How much Claude Code tells you about an oversized request depends on the route the request took. A direct connection, where the Claude API itself does the rejecting, lets Claude Code measure the conversation and say whether recovery is possible. Traffic passing through a proxy, a gateway, or a cloud provider gets no such tailoring. Those users see only the general `Request too large` message: `Request too large (max 32MB). Accumulated images and attachments in the conversation pushed the request over the limit. Run /compact, or double press esc to go back and remove attachments.`